**Reading a scan summary that starts with "The scan couldn’t open every file."**

A scan record whose summary opens with "The scan couldn’t open every file." describes a skill or plugin whose readable content passed but which also carries files that were left unopened: a program, a compiled library, an archive, or an Office file able to hold macros, like `.docm`. In Claude Desktop on third-party (3P), skill scanning labels that skill or plugin **Caution** rather than **Pass** because of the kind of file it includes.